**New to this API. When I list memory stores, what order do they come in, and what do I get if my filters match nothing?**

The Claude API's beta List Memory Stores endpoint (`GET /v1/memory_stores`) returns the stores for the current page in a field named `data`. That field is an array of `BetaManagedAgentsMemoryStore` objects, the type that represents one memory store, and the order is newest first. The most recent store on the page is therefore the first element.

When no stores match your filters, for example a `created_at[gte]` time later than any store's creation, `data` is an empty array. Have your code treat an empty `data` as "no matching stores."